**Employment-at-will across jurisdictions, as compared by the employment-legal hiring-review skill**

The hiring-review skill in Anthropic's employment-legal plugin (repository anthropics/claude-for-legal) defines at-will employment as an arrangement in which either party can terminate without cause or notice, subject to statutory exceptions. It states that the concept does not exist outside the US. The table sets out the skill's description of each jurisdiction it names.

| Jurisdiction | At-will? | What the skill says applies |
|---|---|---|
| US (most states) | Yes, the default | Offer letters often include at-will language to defeat implied-contract arguments. |
| Montana | No | The Wrongful Discharge from Employment Act requires cause after probation. |
| UK | No | Employees have statutory protections from day 1. Unfair dismissal protection applies after 2 years of service, and automatic unfair dismissal for protected reasons applies from day 1. |
| EU | No | Termination requires cause, notice, and often works council consultation or collective redundancy procedures. |
| Australia | No | Fair Work Act minimum notice periods, unfair dismissal protections and the NES apply. |
| Canada | No | Common law reasonable notice can run to months, alongside ESA minimums and wrongful dismissal exposure. |
| Singapore, other APAC | No | Employment Act and contract-based protections apply. |

Two entries also carry rules about the letter itself. For the UK, the skill says the offer letter must contain the written statement of particulars under ERA 1996 s.1, meaning pay, hours, notice period, holidays, pension, and disciplinary/grievance procedures. For the EU, it says that offer letter requirements vary by member state, although notice periods and written particulars are standard.

Montana is the one US state that the skill singles out, so in its account a US work location does not by itself mean that at-will employment applies.